About 8, 12, and 15 words are the sentence-length bands for kindergarten through grade 2, grades 3–5, and grades 6–8 respectively, and the middle band also allows no more than one subordinate clause. They apply to each sentence a student reads in a short formative math check, measured on the stems and choices as actually written. Claude is asked to meet these bands by the cross-cutting checklist in k12-check-for-understanding, a skill from Anthropic's k12-teacher-skills repository.